The legal-hold skill in Anthropic's `litigation-legal` plugin describes a legal hold as "the most mechanical high-stakes document in-house counsel writes." In its account the notice itself is templated, and the failure modes are operational: a hold can be issued too late, scoped too narrowly, never refreshed, or never released. The skill covers four phases, which it lists as issue, refresh, (release) and track.